`client.beta().agents().create(...)` and `client.beta().environments().create(...)` are the in-code way to make Claude Managed Agents (beta) resources with the Rust SDK. They serve as the fallback to the recommended route, which is syncing version-controlled files with the `ant apply` CLI command. When they are used, they run during setup, and the `.id` from each response gets stored.

```rust
// setup only; env_params is EnvironmentCreateParams, agent_params is AgentCreateParams
let environment_id = client.beta().environments().create(env_params).await?.id;
let agent_id = client.beta().agents().create(agent_params).await?.id;
// store both IDs for later use
```